**Q: How are calculated numbers, say gross margin, documented in the S&P Global earnings-preview-beta report?**

A derived figure gets an appendix entry that shows its formula, with every input hyperlinked to that input's own reference entry, and the label "S&P Capital IQ (calculated)". The template, in the S&P Global plugin of anthropics/financial-services, writes gross margin as gross profit divided by revenue:

```html
<span class="formula"><a href="#ref-3" class="data-ref">Gross Profit $XX.XB</a> / <a href="#ref-1" class="data-ref">Revenue $XX.XB</a> = XX.X%</span><br>
<span class="src-label">S&P Capital IQ</span> (calculated)
```

Year-over-year (y/y) revenue growth is handled the same way. It is the difference between the two quarters' revenue divided by the comparison quarter's revenue, again with the inputs linked.